**Q: Managed connector blocked by a Conditional Access "managed device" policy. Claude Desktop, 3P deployment. Fix?**

Configure `managedMcpServers[].oauth.authFlow` on that connector's entry, meaning the `authFlow` field under `oauth` in an item of `managedMcpServers`. Claude Desktop v1.25927.0 (2026-08-04) added this setting for third-party (3P) deployments. It lets a managed connector sign in through the operating system's Microsoft Entra account broker on Windows and macOS, so Conditional Access policies that require a managed device no longer block the connector. One exception applies: devices without a broker keep using browser sign-in, so the broker route helps only on machines that have one.